**A user-messaging tool for reports made before `wait`**

A user-messaging tool is a tool that sends the user a message, and the sample version, `send_to_user`, isn't specific to one model. An async tools application on the Claude Messages API adds one when it has to show reports that Claude makes before calling `wait`. Setup has two parts. The tool is declared in `tools` on the first request, as the wait tool is. The system prompt tells Claude to use it for those reports and to reply in ordinary text when no call is running.